# Worked example: practicing file validation with Claude Code's Learning style

Priya uses the Claude Code VS Code extension and wants coding practice while building an upload feature. She picks Learning, a built-in output style (a set of session-wide instructions for how Claude responds).

**Selecting it.** She types `/` to open the command menu, chooses **Output styles**, and selects Learning. This menu also shows custom styles and requires Claude Code v2.1.257 or later. In a terminal, she would run `/config` and select **Output style**.

**The routine work.** Claude builds the form and the image checks itself. Along the way it adds `Insight` blocks, the same short explanations of its choices that the Explanatory style produces.

**The handoff.** Validating documents involves a real design decision, the kind of piece that Learning reserves for the user, like error handling, a data structure, or business logic with several valid approaches. Claude inserts a `TODO(human)` comment in `upload.js` and sends this request:

```text
● Learn by Doing

Context: The upload form is in place and calls validateFile() before accepting a file. Size and type checks work for images, but the switch statement has no handling for documents yet.

Your Task: In upload.js, implement the case "document" branch inside validateFile(). Look for TODO(human).

Guidance: Decide on a size limit for documents and whether the file extension has to match the MIME type. Return {valid: boolean, error?: string}.
```

Context reports what exists, Your Task states what to write, and Guidance names what to weigh. Claude does nothing further until Priya responds.

**Finishing.** Priya writes the few lines at the comment and tells Claude that she's done. Claude replies with one `Insight` about her code and resumes the task.